**Denying read access to paths in the TypeScript Agent SDK sandbox**

When an agent runs commands in sandbox mode and a directory should stay unreadable to them, the application adds a file path pattern for it to the read-deny list. The TypeScript Agent SDK leaves that list at `[]` when nothing is supplied. It is passed to `query()` under `options.sandbox.filesystem`, an object of type `SandboxFilesystemConfig`, and the property is called `denyRead`.

```typescript
import { query } from "@anthropic-ai/claude-agent-sdk";

for await (const message of query({
  prompt: "Build and test my project",
  options: {
    sandbox: {
      enabled: true,
      filesystem: { denyRead: ["/srv/other-project"] }
    }
  }
})) {
  if ("result" in message) console.log(message.result);
}
```